**The grand unified eval, and why to avoid it**

A grand unified eval is a single eval that attempts to cover every flow of a Claude-powered application at once, and building one is a recognized failure mode. The intended scope is narrower: each eval handles exactly one flow. An application with six flows therefore calls for six separate evals. When someone asks for an eval of one particular flow, the work is to build that one and stop.